When paging through Zoom Contact Center historical analytics keeps repeating the first page, client code should be given duplicate-page detection and stop conditions. Every filter parameter should stay stable across requests, sort and filter inputs should not change mid-stream, and the token should be used exactly as it was returned. The Zoom plugin for Claude gives this pattern under "Analytics Pagination Repeats First Page", for a `next_page_token` that loops the same records.